**Demands from the FTC, SEC, DOJ or a state attorney general**

Requests from regulators such as the FTC, the SEC, the DOJ or a state attorney general do not follow the same rules as an ordinary civil subpoena, and the posture toward them differs too. It is often more deferential, and the stakes are also often higher. That is the characterization that Anthropic's `subpoena-triage` skill, in the claude-for-legal repository's litigation-legal plugin, gives to the type it labels the regulatory civil investigative demand (CID).